**My reconciler resets its "attestation missing" counter whenever a control comes back `not_evaluated`. Correct for row 10 placeholders in the Compliance API Security posture check?**

No, leave the counter alone. A row 10 placeholder stands in for the missing activity behind an attestation that the response showed. You resolve it when two runs in a row do not show the attestation. A run that shows `not_evaluated`, or that did not read the organization, neither counts toward those two runs nor restarts them.

Take this sequence: attestation absent, then `not_evaluated`, then absent again. The middle run is ignored, so the third run completes the pair and the placeholder resolves.

If the attestation shows again afterward, reopen that same placeholder instead of creating a new one.